Can a response run past the 128K tokens that Claude Mythos 5.2 allows on the synchronous Messages API? A beta option raises the ceiling to 300k output tokens, but it applies to the Message Batches API, and Mythos 5.2 is absent from its supported models. Those models are Claude Haiku 5.5; Claude Sonnet 4.6, 5 and 5.5; and Claude Opus 4.6, 4.7, 4.8, 5 and 5.5. The beta header that enables the larger output is `output-300k-2026-03-24`.